A site reliability engineer, Dev, compares two deletion numbers coming from Claude Code after a cleanup run. One says 12 and the other is much larger, and he isn't sure which one means "conversations removed."

Both belong to the `claude_code.retention_sweep` OpenTelemetry event (Claude Code v2.1.227 or later), logged when the sweep deletes data older than `cleanupPeriodDays`. They measure different things.

`transcripts_deleted` is the count of session transcripts removed, meaning the top-level `~/.claude/projects/*/*.jsonl` files. That is the number Dev wants for conversations.

`session_files_deleted` is broader. It counts what the session-files sweep removed: the transcripts together with each session's companion files, such as sidecars, recordings, and tool results. Since it includes the transcripts, Dev shouldn't add the two figures together. Both counts appear only on events whose `result` is `"complete"`.